Hana builds data pipelines for a manufacturer and has never handled a lab instrument. Her recurring chore is moving records from one file format to another and checking them against house rules. She is looking for a worked model of how a Claude skill could support that.

The instrument-data-to-allotrope skill in Anthropic's anthropics/knowledge-work-plugins repository (bio-research plugin) converts lab instrument files to Allotrope Simple Model (ASM) format, and it labels itself an example skill. By its own description, it demonstrates how skills can support data engineering tasks: automating schema transformations, parsing instrument outputs and generating production-ready code.

The skill also says that its pattern reaches beyond lab data: "This pattern can be adapted for any data transformation workflow where you need to convert between formats or validate against organizational standards." Hana's work involves both of those activities.